EFS is the short name for Enterprise Frontier Safeguards, an Anthropic offering whose status is beta. One of its features, customer-owned storage, keeps a workspace's Sealed Safety Data in a bucket in your own cloud account. EFS is available under your agreement with Anthropic. Examples of such an agreement are the Internal use only terms, the Commercial Terms of Service at https://www.anthropic.com/legal/commercial-terms, and the Service Specific Terms at https://www.anthropic.com/legal/service-specific-terms.